# Troubleshooting: Details Go Missing After Context Size Collapses

**Applies to:** agents on the Claude API that use compaction, the `compact_20260112` context edit with the beta `compact-2026-01-12`.

**Symptom.** Token counts fall from well over 100,000 to a few thousand between turns, and a specific value from an earlier file is no longer available to the agent.

**Cause.** The context crossed the compaction trigger, and a summary took the place of the earlier turns. A drop of this size matches the Claude Cookbook demo of March 20, 2026. There, a research agent had read eight files of about 27,000 tokens each when compaction fired at turn 4. A summary of about 2,783 tokens replaced all prior turns, and the next turn's context was 5,635 tokens.

**Diagnosis.** Run probes against the summary. Each one is a Python tuple of question, answer key and whether the detail is expected to survive, with high-level facts and obscure specifics both represented.

```python
# summary_text: the content of the compaction block
probes = [
    ("What is the approximate median lifespan of C. elegans at 20°C?", "18", True),
    ("In appendix Table A2, what was the effect magnitude for the IIS "
     "reduction intervention in cohort 2?", "55", False),
]
survivors = {True: 0, False: 0}
for question, answer_key, expected_survive in probes:
    if answer_key.lower() in summary_text.lower():
        survivors[expected_survive] += 1
print(f"high-level: {survivors[True]}, obscure: {survivors[False]}")
```

**Response.** Switching compaction off brings the growth back. In that demo, the task peaked at 335,279 tokens with no context management, against 169,164 tokens with a 180,000-token trigger and a single compaction event. The `instructions` parameter offers a way to change how the summary is written, but custom instructions completely replace the default summarization prompt and must supply the full framing.